Only a memory store can be attached to certain Claude Managed Agents (beta) sessions, and only as part of creating the session. An attempt to give those sessions a resource of type `file` or `github_repository` is rejected, which leaves `memory_store` as the sole accepted type. The restriction comes from the environment that the session references: it applies to self-hosted environments, whose type is `self_hosted`.